Oskar manages the budget for a platform team on a self-serve Claude Enterprise plan. A migration sprint is coming, and he wants to know how much each engineer can use Claude and Claude Code, the terminal coding tool, before being cut off. He has been searching for a per-person allowance to plan around.

No such allowance exists on his plan. Usage-based Enterprise plans, which include self-serve Enterprise, have no per-seat usage limits. Usage is based on consumption and billed at API rates. For Oskar, the thing to plan for is the bill, which follows how much the team consumes during the sprint.

Team plans and seat-based Enterprise plans work differently. They have included usage limits, and organizations on those plans can enable extra usage to continue past them.